`/list-agents`, also available as `/peers`, checks whether a Claude Code session has cross-session messaging, the feature that lets Claude send text between your sessions. An unrecognized command means the session lacks the feature, so work through the requirements, beginning with `claude --version`. If the command works but a send didn't arrive, messaging is on and something narrower applies. Examples are a permission deny rule that removes the `SendMessage` and `ListAgents` tools, or inbound controls in the receiving session that hold or drop the message.